**`/mcp` and checking loaded tools in Claude Code**

`/mcp` is the Claude Code command to run when you need exact MCP tool names. For a broader view of what's loaded in a running session, ask Claude directly, and it gives a conversational summary:

```text
What tools do you have access to?
```

Checking is useful because the exact tool set depends on your provider, platform, and settings.